**Recognizing a 429 caused by a user's spend limit**

When the Claude apps gateway turns down a request because the user has hit their spend limit, the reply carries status 429. To identify that cause, a client can read the field `error.details.error_code`, which holds the value `spend_limit_reached` in this case. The gateway began including this field and value with Claude Code version 2.1.333, dated November 30, 2026.